An MCPB-packaged MCP app is the local deployment shape in Anthropic's `build-mcp-app` skill. Its widget mechanism is the same as that of a remote MCP app, but the server runs locally inside an MCPB bundle. The skill recommends it when the widget needs to drive a local application, for example a file picker that browses the actual local disk or a dialog that controls a desktop app. Packaging mechanics are deferred to the `build-mcpb` skill.